A freelance mobile developer named Oksana has three prospective clients who each want live video inside an Android app: a clinic, a tutoring company and a utility contractor. She wants a quick list of app patterns to compare their requests against before she writes estimates.

The Zoom plugin, a Claude plugin for planning, building and debugging Zoom integrations, includes such a list. It lives in the `partner-built` folder of Anthropic's `knowledge-work-plugins` GitHub repository, and its `video-sdk` skill lists five high-level Android scenarios for the Zoom Video SDK:

1. Telehealth mobile room
2. Creator live session app
3. Support escalation with media
4. Field operations collaboration
5. Education small-group Android client

Her clinic lines up with the first, the contractor with the fourth and the tutoring company with the fifth. The file is `partner-built/zoom-plugin/skills/video-sdk/android/scenarios/high-level-scenarios.md`.